Warp, the AI-powered terminal and agentic development environment, had raised $73M as of an August 26, 2026 article about the company on Anthropic's Claude site. The same article reported that 800K monthly developers built on Warp and that 56% of the Fortune 500 used it. To that date, 10M Claude Code sessions had run inside Warp, at more than 400K per week, and total Warp Agent conversations stood at 40M.